Bringing a new person on board after the subscription has been canceled is possible only within a limit. An organization on a canceled Claude Team plan can fill up to five members, provided it currently has fewer than five, and only until the billing cycle ends. For any other membership change, such as going past five members, the way forward is resubscribing.